**Q: Our infrastructure lives on Google Cloud. Before picking one of the Claude for commerce implementations, does the choice limit where the model calls go?**

It does. Claude for commerce, the open-source blueprint for shopping and merchant agents, implements each agent three ways, and the platforms available depend on which one you pick:

| Runtime path | Runs against |
| --- | --- |
| Messages API | Claude API, Amazon Bedrock, Claude Models on Google Cloud (Google managed), Microsoft Foundry, or your own gateway |
| Claude Agent SDK | The same five options |
| Claude Managed Agents | Claude API |

To use Claude Models on Google Cloud (Google managed), build on the Messages API or Agent SDK runtime. The Claude Managed Agents path would put you on the Claude API instead.